# Design note: shipping Claude Code plugins as zip archives

**Context.** Our Claude Code plugin marketplace is a `marketplace.json` catalog that users add by URL. In that arrangement Claude Code fetches the catalog alone. Our first draft gave one entry the `source` value `./plugins/formatter`, and installing it failed with `its marketplace entry path does not stay inside the marketplace directory`.

**Options.** We could host the marketplace in a git repository, which Claude Code clones in full, or we could give every entry a source that is fetchable on its own, such as a `github` repository or an `archive` URL.

**Decision.** Each plugin is published as a zip and listed with an `archive` source, which Claude Code downloads from our server at install.

**Constraints on the server.**

- A zip download can't exceed 256 MiB.
- The server has 120 seconds to respond.
- Five redirects is the maximum. Each target must be an `https://` address and can't be a loopback, link-local or cloud-metadata host.
- Headers that we configure on the plugin entry or the marketplace source are absent from any request that a redirect sends to a different origin. A zip that depends on those headers must not sit behind a cross-origin redirect.

**Constraints on the build.** A completed download can still end in a failed install, because Claude Code enforces extraction limits afterward. The packaging step must keep every zip within all four:

| Measure | Limit |
| :- | :- |
| Files and directories | 100,000 |
| Any one file, uncompressed | 512 MiB |
| All content, uncompressed | 1 GiB |
| Uncompressed content relative to the zip | 50 times its size |